A customer and an agent each get their own kind of session in Zoom Cobrowse, so an integration needs a way to tell the two apart. The number 1 marks the customer's side and the number 2 marks the agent's side, written as `role_type=1` and `role_type=2`. This two-role model is documented in the cobrowse-sdk skill of the Zoom plugin, a partner-built Claude plugin kept in Anthropic's knowledge-work-plugins repository.